Pulling candidate data automatically, updating statuses and tracking pipeline metrics in real time all depend on one condition in Anthropic's HR plugin: an applicant tracking system (ATS) has to be connected. The plugin's README says it works standalone with the user's own input and gains capability when tools such as an ATS are connected. The instruction for that connected case is written into the `recruiting-pipeline` skill in the anthropics/knowledge-work-plugins GitHub repository.